**Newbie question: my Legal Builder Hub profile has a "practice profile", an "installed starter pack" and "watched registries". How are those different?**

Each one holds a different kind of information in the profile of Anthropic's Legal Builder Hub plugin, which discovers and installs community legal skills. The practice profile lists the practice areas in scope for you, and the hub uses it to recommend community skills. The installed starter pack is a record of which plugins and skills were installed through the hub, along with the install source for each. Watched registries are the GitHub repositories or URLs that the hub pulls community skills from. All three appear as sections you can pick when you run `/legal-builder-hub:customize`.